A scientist's own interests and the expertise of the lab determine which project choice should be held fixed. Someone starting from the idea of a T cell engineered to make GLP-1 (glucagon-like peptide-1) could commit to GLP-1 delivery or commit to the engineered cell, and either route can become a great project, though not the same one. That is the key insight drawn from the GLP-1 case study in the Parameter Fixation Strategy, part of the scientific-problem-selection skill in Anthropic's Bio-Research plugin.